The quick start path of the litigation-legal plugin's `/cold-start-interview` skill asks only Part 0, which covers role, practice setting and integrations, plus the path branch. Everything else in the config is written with `[DEFAULT]` markers. The closing message says that sensible defaults were used for risk calibration, house style and case-theory scaffolding, and adds: "When a skill's output feels off, that's usually a default you should tune — it'll tell you which."